**Q: I looked for marketplaces under `client.Organization.Plugins` in the Anthropic Go SDK and found nothing. Where are they?**

A: Plugin marketplaces are a separate resource in anthropic-sdk-go, `client.Organization.PluginMarketplaces`. `Get` and `Update` both take a marketplace ID string, use /v1/organizations/plugin_marketplaces/{marketplace_id}, and return `*anthropic.PluginMarketplace`. `Get` sends GET with an `anthropic.OrganizationPluginMarketplaceGetParams` query, and `Update` sends POST with an `anthropic.OrganizationPluginMarketplaceUpdateParams` body. `List` needs no ID. It takes `anthropic.OrganizationPluginMarketplaceListParams`, calls GET /v1/organizations/plugin_marketplaces, and returns the cursor-paginated `*pagination.PageCursor[anthropic.PluginMarketplace]`.

```go
all, err := client.Organization.PluginMarketplaces.List(ctx,
	anthropic.OrganizationPluginMarketplaceListParams{})

m, err := client.Organization.PluginMarketplaces.Get(ctx, marketplaceID,
	anthropic.OrganizationPluginMarketplaceGetParams{})

// body: anthropic.OrganizationPluginMarketplaceUpdateParams
m, err = client.Organization.PluginMarketplaces.Update(ctx, marketplaceID, body)
```